A 3D-print shop's quoting tool already handles two known Claude failures and now needs a safety net that records a status code for everything else. The developer is unsure where in the `catch` block the general case belongs.

In the Claude TypeScript SDK, that net is `Anthropic.APIError`, the base class that all the SDK's exception classes extend. It has a typed `status` field, so the branch can log `error.status` next to `error.message`.

Its place is at the bottom. A `RateLimitError` is also an `APIError`, so a general check placed first would capture it before its own branch is reached. The order runs from most specific to least specific:

```typescript
try {
  const response = await client.messages.create({
    model: "claude-opus-5-6",
    max_tokens: 16000,
    messages,
  });
} catch (error) {
  if (error instanceof Anthropic.BadRequestError) {
    console.error("Bad request:", error.message);
  } else if (error instanceof Anthropic.RateLimitError) {
    console.error("Rate limited - retry later");
  } else if (error instanceof Anthropic.APIError) {
    console.error(`API error ${error.status}:`, error.message);
  }
}
```